Pulling a webpage or a PDF into a Claude API conversation costs only tokens. Whatever retrieved content enters the conversation context is billed at the standard token rates of the model in use, and nothing is added for the act of retrieving it. The size of the content is thus what drives the cost. The tool priced this way, with no charge beyond tokens, is web fetch.